**Team Briefing: What Adopting the Asana Plugin for Claude Code Involves**

This briefing covers three points about the Asana plugin in the Claude plugin marketplace: what it adds to Claude Code, how it gains access to Asana, and what has to happen before first use.

**What it adds.** The marketplace listing says the plugin connects Claude Code to Asana's work management platform with 30+ tools for project and task management. Users operate them through natural language commands, directly in their development environment.

**How access works.** Authentication is by OAuth, a standard that lets an account holder authorize an application to access an account. The plugin uses OAuth with the user's Asana account, and the listing gives secure access to workspace data as the purpose.

**What must be done first.** The plugin requires users to set up their own Asana OAuth app. This is a one-time task, and the order matters: install the plugin first, then run the setup command.

```
/asana-setup
```

The second and third points are linked. OAuth is the plugin's authentication method, and the OAuth app it requires is the user's own, set up once by way of `/asana-setup`. A team planning to use the plugin's more than 30 tools should therefore count two steps at the start, the installation and the one-time OAuth app setup that follows it.